Priya, a personal trainer, has a new client starting on Monday. She needs to put together a training program, give it to that client, and adjust it after the first week. She has the Fysigo plugin for Claude and wants to know which part of it applies to such requests.

That part is `fysigo-mcp`, a component included in the plugin and marked "18+ only." It exists for running a Fysigo coaching practice through the Fysigo MCP server. Its description sets two conditions for use: the Fysigo tools are connected, and a coach or member makes a request such as to "build, change, assign, review or log a training program." Priya's three tasks match build, assign and change. Because the description names members alongside coaches, a member's request to log a program fits too, provided the Fysigo tools are connected.